**Q: I figured plugins synced from claude.ai were skills only, and that hooks or servers would need a proper marketplace install. Is that how it works in the Claude Code terminal?**

No, the terminal loads much more than skills. A synced plugin is one that you or your organization turned on for your claude.ai account, and it appears as `<name>@synced`. In a terminal session, Claude Code loads its skills, agents, hooks, MCP servers and LSP servers. It gets the same trust as a marketplace plugin that you installed yourself.

You need to be signed in with your claude.ai account, on Claude Code v2.1.273 or later, for terminal syncing. This component list describes terminal sessions, and Cowork has its own component support table on claude.com.